**`CLAUDE_CODE_ENABLE_XAA` removed from Claude Code**

`CLAUDE_CODE_ENABLE_XAA` was an experimental sign-in for MCP servers in Claude Code, and version 2.1.352 removed it. The removal covers the related names `claude mcp xaa`, `--xaa`, `oauth.xaa` and `xaaIdp`. Servers that used this sign-in now use normal OAuth sign-in, which takes place in `/mcp`.